Before his company tailors a Claude plugin to its own setup, an IT administrator asks which kinds of company details Claude is guided to look up. The list is in search-strategies.md, a reference file of the cowork-plugin-customizer skill in Anthropic's knowledge-work-plugins repository. The skill belongs to the cowork-plugin-management plugin, and the file gives query patterns for gathering organizational context during plugin customization.

The searches fall under two headings. "Finding Tool Names" has six categories: source control, project management, chat, analytics, design and CRM. "Finding Organization Values" has three: workspace/project IDs, team conventions, and channel/team names. That makes nine categories in total. The first group identifies which products the company uses, such as GitLab or Figma. The second group identifies details particular to the company, such as how it handles estimation or what its channels are called.